**Q: I've negotiated plenty of vendor paper and want to compare notes. Which phrases does Anthropic's vendor AI review look for when it hunts for flow-down wording?**

Flow-down wording is contract language that passes a vendor's obligations on to its subprocessors. The `vendor-ai-review` skill in Anthropic's claude-for-legal repository lists five phrases for Claude to look for in the vendor contract:

- "subprocessor obligations no less protective than"
- "flow-down of data commitments"
- "back-to-back terms"
- "Provider shall ensure that its subprocessors are bound by"
- "equivalent obligations"

This search is the first step of the skill's flow-down test. What Claude does next depends on the result: it quotes and verifies the language when present, and it drafts a redline requiring flow-down when absent.